The `/brief` skill in Anthropic's legal plugin sets two standards for the briefs it generates. They should be actionable, meaning that every item has a clear next step or a reason for inclusion. They should also be concise, which the skill spells out as "Link to source materials rather than reproducing them in full". Both standards are among the skill's general notes.